**Q: I assumed the RavenDB plugin for Claude mixes read tools with a few that can change things, like most database tooling. Correct?**

No. The RavenDB plugin in the Claude marketplace is an MCP diagnostics server that exposes 21 tools, and every one of the 21 is read-only. None of them is a write tool. The tools are what an AI agent calls to inspect a RavenDB cluster once the server is pointed at it, covering cluster, database, index, task, storage and performance state, along with logs, support packages and read-only data. The server as a whole is described as read-only, which matches its purpose of diagnosing a cluster rather than modifying it.